**Where regional disclosures were gathered in Anthropic's Privacy Policy**

Readers looking for region-specific additions to Anthropic's Privacy Policy got a single place to check in early 2026. In a revision that took effect on January 12, 2026, Anthropic brought these regional supplemental disclosures together under one heading, and it counted the consolidation as a minor update. The part of the Privacy Policy that received them was Section 11.